**Lab plan: learning Claude tool use in Python, by hand and then with the runner**

This lab builds one small tool, an adder named `calculate_sum`, and uses it with the Messages API in two ways.

**Exercise 1: define the tool.** Specify the tool's schema and write a description that tells Claude what the tool is for. Both belong to defining tools on Claude Platform, as does controlling when Claude calls them.

**Exercise 2: handle a call yourself.** In a manual loop, your code parses the `tool_use` blocks that Claude returns and formats a `tool_result` response for the call. Make the function fail on purpose and handle that error with `is_error`.

**Exercise 3: consider several calls.** Claude supports parallel tool calls. Parallel tool use can be turned on or turned off by the developer, so write down which setting your application should have and why.

**Exercise 4: hand the loop to the SDK.** Rewrite `calculate_sum` with type hints, a docstring and the `@beta_tool` decorator, then pass it to the Python tool runner, which runs tools and manages conversation state automatically:

```python
client = anthropic.Anthropic()
runner = client.beta.messages.tool_runner(
    model="claude-opus-5-6",
    max_tokens=1024,
    tools=[calculate_sum],
    messages=[{"role": "user", "content": "What is 15 + 27?"}],
)
print(runner.until_done())
```

Encode the sum as a string before returning it, since a number counts as structured data and must be encoded that way.

**Exercise 5: swap the model.** Replace `claude-opus-5-6` with `claude-sonnet-5-5`. The call still goes through `client.beta.messages`, and the tool runner is still a beta feature, as it is on every Claude model.